**Q: Scoring in the Bio-Research plugin's risk skill: a 5 means I'm most confident, correct?**

It's the reverse. In Phase 3 of the Risk Assessment and Assumption Analysis skill in Anthropic's Bio-Research plugin, the phase that builds the Assumption Analysis Table, a higher Risk Level means lower confidence that the assumption is true or will work:

- 1 is very likely (>90% confidence).
- 2 is likely (70-90%).
- 3 is uncertain (40-70%).
- 4 is unlikely (10-40%).
- 5 is very unlikely (<10%).

Each assumption also receives a second score, Time to Test, which is the number of months before you will know whether the assumption is valid.